Midway through a long refactoring session, a site reliability engineer opens `/mcp` in Claude Code to bring back a monitoring server that worked earlier that day. He selects **Reconnect** and gets:

```text
MCP server <name> is blocked by enterprise managed policy
```

Here `<name>` is the server's name. Claude Code shows this message when a server becomes blocked while a session is running and the user either selects **Reconnect** or turns the server back on in `/mcp`. Both actions make Claude Code run its allowlist and denylist checks again, so toggling the server leads to the same result.

Restarting won't restore it either: a configured server that policy blocks at startup is just missing from `/mcp` and `claude mcp list`. He should ask his administrator about the policy change.